The 30-day data retention requirement of Covered Models applies to iOS and macOS apps that call the Claude API with App Attest. Claude Fable 5.2 and Claude Opus 5.6 are two such models. Each time the app calls one, Anthropic retains the response along with the request, including the earlier messages that the request contains. The developer should declare this retention in two places: the App Store privacy details and the app's privacy policy.